Priya maintains a Claude Code plugin that drafts release notes. She has written a folder of test prompts and pass/fail checks, and until now she has pasted each prompt into a session by hand to see whether the plugin still behaves.

The shell command `claude plugin eval` (Claude Code v2.1.269 or later) runs that suite for her and scores the results. Three kinds of input shape a run:

- The target argument picks which plugin and which cases run.
- `--allow-tools` grants any tool the cases need beyond the read-only set.
- The remaining options set run count, models, cost, and output.

```bash
claude plugin eval . --allow-tools Write --runs 3
```

Each run, and each grader that uses a judge model, is a real model call on her account, counted against her plan's usage or her API bill.